A Message Batches API batch on the Claude API has two size ceilings and one retention window. It holds up to 100,000 requests or 256 MB, so a batch of large requests can reach the size cap long before the count cap. Its results stay available for 29 days. That period is counted from the moment the batch was created, not from when processing ended, so any processing time comes out of the 29 days.